**One output format for the life of a thread helper**

An extraction pipeline on Claude API message threads (beta) can't ask for invoices in one schema on turn one and switch schemas on turn five. The SDK helper takes the structured output format when it is created, and later turns can't alter it. To obtain the parsed result, Java developers create the helper with `thread(...)` and `outputConfig(MyClass.class)`, C# developers create it with `client.Beta.Messages.Thread<T>(...)`, and Python and TypeScript developers call `thread.parse(...)`.